A marketing intern has been told to link the team's apps to Claude and does not know where to begin or which button to press. The starting point is claude.ai/directory, Anthropic's directory of recommended tools for Claude, introduced on July 14, 2025. There she picks a tool and clicks "Connect" to authenticate. For a desktop extension, which links Claude to an application on the local computer, the button is "Install" instead. Once that step is done, Claude gains access to her work context. If she wants to look through the featured tools, Anthropic also lists them at anthropic.com/partners/mcp. At launch, connectors to remote apps and services were available to paid plan users only.